Audiobook scripts stream paragraph by paragraph into a narration studio's editor. The editor simply appends whatever arrives, and one afternoon a chapter's opening appears twice, right after a different model took over from one that declined partway.

Two Claude API features meet in this case. The studio has Resumable Messages turned on, and it also uses server-side fallback, the beta Messages API feature that retries a refused request on another model (`fallbacks` field, `server-side-fallback-2026-07-01` beta). With Resumable Messages on, the fallback model doesn't pick up where the first model stopped; it starts the interrupted text again.

The editor needs to notice the handover. A `fallback` block in the response content marks the point where one model passed to the next. At that marker, the editor can discard the first model's interrupted text and show the fallback model's version in its place.